The operations dashboard at a freight-tracking company polls Anthropic every minute and paints a green or red light for the company's own bucket. An engineer changes the bucket's permissions, refreshes, and sees the same color as before.

That dashboard calls `GET /v1/organizations/external_storage/{external_storage_id}` in the Claude Admin API, with the `anthropic-beta: efs-2026-10-01` header, to read a customer-owned storage bucket. The call does not test the bucket when it is made. It reports a stored outcome of Anthropic's check, which runs once a day.

Two fields describe that outcome. `status.healthy` tells whether the bucket passed the most recent check that reached a result. `status.last_checked_at` gives the time of that check. The dashboard should display both together, for example "passed as of" a timestamp, so that nobody reads the light as the bucket's state at this moment.